`dispute_resolution`, `insurance_requirements` and `audit_rights` are three `classify` columns in the "M&A Diligence — Standard" schema from Anthropic's claude-for-legal tabular-review skill. They record how disputes are resolved, what insurance must be maintained and whether either party has audit rights, each with its own fixed options.

```yaml
    - id: dispute_resolution
      options: [litigation, arbitration_binding, arbitration_nonbinding, mediation_first, silent]

    - id: insurance_requirements
      options: [none, general_liability, professional_liability, cyber, workers_comp, umbrella]

    - id: audit_rights
      options: [none, counterparty_may_audit_target, target_may_audit_counterparty, mutual]
```

The `label`, `type` and `prompt` lines are omitted above.